A proposed agent may suit the work and promise value, yet the organization may not be ready to build it. For that reason, no dedicated team is assigned until five things are each either in place or firmly dated. They are systems and environments, process knowledge, data access, people, and security and compliance. Anthropic's forward deployed engineering team checks this list in Phase 1 of its agent playbook, at the checkpoint that asks whether the use case is ready to build.